If colleagues will need to work from the same playbook files in Claude, one setting matters at creation time: the Project coordinator switch, when it is shown, has to be off for the project to be shareable with the team. The full sequence is Projects, then New project, then a name and a check of that switch, then Create project. Files such as the playbook and form NDA go in afterward, together with the project instructions.